Mireille keeps the books for a small architecture studio. While reconciling the month's expenses, she notices the tax line on the studio's Claude invoice and wants to know what it is based on before she records it.

The answer is the billing address on the Claude account. That address determines how taxes are calculated on Claude purchases, and it should represent the primary place of business receiving the product. Mireille therefore checks which address the account uses.

Where the address comes from depends on the plan. On Pro, Max and self-serve Team plans, it automatically matches the billing address of the payment method. On sales-assisted Team plans and Enterprise plans, it is edited directly in Settings > Billing > Billing Addresses. The studio has a self-serve Team plan, so the address on its payment method is the one behind the tax figure.